A platform engineer at a logistics firm is drawing a sequence diagram for new teammates. Claude works in the company's Slack channels, its sessions run on machines inside the company network, and she wants to know what happens first when a session calls the internal issue tracker.

Her setup is Claude Tag with a self-hosted environment and a self-hosted Agent Proxy, a proxy the company runs in its own network to carry the sessions' outbound traffic. It's in public beta. When a session sends a request over HTTP or HTTPS, the proxy first sends Anthropic a check that describes the request, and it forwards nothing before that. Her diagram needs an arrow from the proxy to Anthropic ahead of the arrow to the tracker. One exception belongs in a footnote: requests to the Anthropic API itself can go through without their own check.